Custom roles are a Claude Enterprise plan feature, not offered on Team plans, for controlling feature access at the group level. A member who is set to "Custom roles" starts with no default permissions at all. Everything that member can access comes from the custom roles assigned to their groups, so the permissions listed for User, Admin, Owner and Primary Owner do not describe them.